Municipal bond trades reported to MSRB RTRS can be queried from Claude by way of a marketplace plugin. The same plugin also handles corporate, agency and securitized bond trades reported to FINRA TRACE, so someone studying municipal trading and corporate trading can use one plugin for both. It appears in the Claude marketplace under the name ICE Data Services.